**Getting notified instead of polling**

Every five minutes, a cron job written by Jonas checks his organization's user profiles and external keys for changes. Most runs find nothing, and real changes are noticed late.

Webhooks, which deliver events to an endpoint when something happens, fit better, and the Anthropic TypeScript SDK added the relevant pieces in stages. Version 0.137.0 (2026-10-20) added organization webhook endpoints and user profile enforcement events. Version 1.7.0 (2026-11-09) added the `user_profile.program_status_updated` webhook event and made organization webhook endpoints accept it. Version 1.10.0 (2026-11-17) added webhook events for external key failure and recovery.

Jonas upgrades to 1.10.0, sets up an organization webhook endpoint, and writes handlers for the enforcement events, for `user_profile.program_status_updated`, and for the external key failure and recovery events.